Fine-tuning a model means choosing a base model, setting hyperparameters, then starting a run and tracking it. From a Claude conversation, a user can look through available base models, receive hyperparameter recommendations for their dataset, and launch AutoScientist training runs whose progress they can then monitor. The Claude marketplace plugin that provides these fine-tuning steps is Adaption.